**Sandboxing, remote control, scheduled cloud jobs and voice in Claude Code**

Sandboxing, remote control, scheduled cloud jobs and voice are Claude Code capabilities that are off by default. An organization's policy may also disable them. When a command or flag comes back with "not available," the likely explanation is that the admin has not enabled that capability for the user's workspace.